Being correct about 80% of the time, typically, on things reported with 80% confidence is what lets teams treat a model's confidence levels as reliable indicators. Anthropic's customer case study on cubic, a code review platform that selected Claude Sonnet 4, attributes this behavior to Claude. The case study calls the property confidence calibration.